**`coordinator` to `multiagent_20261001`: member mapping**

A `coordinator` block in Claude Managed Agents (beta) converts to the newer `multiagent_20261001` type like this:

| Old `coordinator` block | New block |
|---|---|
| `agents` entries | `subagents.predefined_agents`, in the same forms |
| An advisor entry | `advisor: {"type": "enabled", "model": ...}` |
| An advisor as the only entry | `advisor` as above, with `subagents` and `workflows` both `{"type": "disabled"}` |

The last row covers an agent that consults an advisor model but does its own work, so delegation and workflow runs both stay off. The converted block is sent whole in one `agents.update()`.